A backend that looks up a Zoom meeting and then reacts to its events over HTTP needs one route for the lookup and another for incoming webhooks, the HTTP requests Zoom sends when something happens. One worked example uses `GET /api/meetings/:meetingId` to fetch and track a meeting and `POST /webhooks/zoom` as the webhook receiver, both served on port 3000 through `app.listen(3000, ...)`. It is written for Node.js and requires three modules: `express`, `axios` and `crypto`. This server is Pattern 1, REST API + Webhooks, in the guide "Retrieve Meeting Details and Subscribe to Events", which belongs to the partner-built Zoom plugin in anthropics/knowledge-work-plugins.